**Q: Suppose a machine has all of these: a credential passed to the Claude SDK in code, `ANTHROPIC_API_KEY` exported, and an `ant` CLI sign-in. What wins?**

The credential passed in code wins, because the SDK puts it ahead of `ANTHROPIC_API_KEY`. Remove that argument and the environment variable takes over. With `ANTHROPIC_API_KEY` set, the SDK and the `ant` CLI use it and don't look for a CLI sign-in or for Workload Identity Federation (the short-lived token method for CI, servers, and clusters). Your sign-in is therefore ignored until the variable is unset. These aren't the only entries in the full precedence order, which also includes `ANTHROPIC_AUTH_TOKEN`. To see which credential the CLI is using, run `ant auth status`.